**Which URLs an MCP server may send a user to**

HTTPS is the only protocol permitted when an MCP server asks a user to open a link for an out-of-band interaction. The client that receives the link has two duties: checking the URL against Server-Side Request Forgery (SSRF) attacks, and showing the user clearly which domain it targets. These are the URL security requirements for URL mode elicitation, set in the Model Context Protocol proposal SEP-1036 (created 2025-07-22). Because SEP-1036 is Final, changes made after its acceptance appear in the current specification and changelog instead.